**Making a skill work beyond one query**

An instruction to join `orders` to `customers` on `customer_id`, filter where `region = 'EMEA'`, and sum `amount` helps with that exact request and no other. A skill in the Agent Skills format serves more requests by describing a method: find relevant tables in `references/schema.yaml`, join them by the `_id` foreign key convention, turn the user's filters into WHERE clauses, and aggregate numeric columns as needed into a markdown table. Teaching the approach to a class of problems in this way is called favoring procedures over declarations.